Does the program want the SDK to keep track of the response, or only to pass events along? That question decides how to stream from the Claude API in Python. If state should be accumulated, the Anthropic Python SDK's recommended answer is the helper `client.messages.stream()`. If raw events are enough and a smaller memory footprint is wanted, the low-level alternative fits, with the caveat that it assembles no final message:

```python
for event in client.messages.create(
    model="claude-opus-5-6",
    max_tokens=64000,
    messages=[{"role": "user", "content": "Describe a lighthouse"}],
    stream=True,
):
    print(event.type)
```